While cleaning up deployment scripts for a dive-shop booking assistant, a contractor finds Claude model IDs for Amazon Bedrock that begin with short codes like `global`, `au` and `jp`. She assumes they are labels a former colleague made up and considers deleting them.

Those prefixes choose the endpoint type on `bedrock-runtime`. The ID `global.anthropic.claude-opus-4-6-v1` is the base model ID for Claude Opus 4.6 with `global.` in front, and that prefix selects global cross-region inference, where requests are routed dynamically for maximum availability.

Every other prefix denotes a regional endpoint, which guarantees data routing through a specific geography and is named after it: `au` stands for Australia and `jp` for Japan.

Prefixes cannot be swapped freely, because each model offers its own set of endpoint types. Before changing one, the contractor should check that the model takes it.